Four values sit on the Owner's screen at a wedding-planning marketplace, and the engineer is asking in team chat for "everything" so he can connect the vendor-calendar MCP server to claude.ai. Pasting all four into the chat would be quickest.

In the setup of a Claude Enterprise MCP tunnel, the values are handed over in two ways. The Owner gives the engineer the tunnel ID, which starts with `tnl_`, and the domain, which looks like `abc123.tunnel.anthropic.com`. The tokens go through the organization's secrets manager.

Both tokens carry real power. Any tunnel client that connects with the connect token can receive any request for the tunnel, and a setup token's holder can add or revoke a certificate authority (CA) on the tunnel. If the engineer uses his own certificates, no setup token is created, and only the connect token goes into the secrets manager.